InvokeModel covers three Claude features on Amazon Bedrock's `bedrock-runtime` endpoint, of which Converse shares one. PDF support works through both APIs. Mid-conversation system messages, which add system instructions after a conversation has begun, are offered through InvokeModel on select models. Compaction on demand, a beta in which a request asks for a summary returned as a `compaction` block, also needs InvokeModel and not Converse, and it is limited to supported models.